On Monday morning, a community theater's volunteer publicist faces a weekend's worth of questions about tickets and auditions, some sent privately and some left under posts. She needs to know which ones still lack an answer, and she wants to check each response before anyone sees it.

The `inbox` component of the Instagram plugin for Claude does this work: it reads, triages and answers Instagram DMs (direct messages) and comments. One condition applies to the listing and sending: the plugin's Instagram connector, which links the account to Claude, has to be signed in. With that done, `inbox` lists the conversations and comments waiting for an answer and drafts replies. It sends only the replies she approves, so a draft she has not approved stays unsent.